Who runs the MCP server is the first question to answer before connecting it to a self-hosted sandbox worker in Claude Managed Agents (beta). The server supplies tool names, tool descriptions, and call results, and all three land in the model's context once its tools are served as custom tools, the kind your own code runs. They count as untrusted input that can sway what the agent does with tools unrelated to that server, including `bash` on the worker host. A server that you neither operate nor trust should not be wrapped as custom tools.